Clicking a row in a travel-planning app's support console should open the full text of one thing the agent remembered, such as a traveler's seat preference. The developer already has that item's ID and has been pulling the whole collection with its text just to pick out one entry.

The agent runs on Claude Managed Agents, where such items are memories (IDs starting with `mem_`) inside a memory store, a collection of text documents that persists across sessions (public beta). A single memory is read with `memories.retrieve`. In the Python SDK:

```python
mem = client.beta.memory_stores.memories.retrieve(memory_id, memory_store_id=store.id)
print(mem.content)
```

The memory ID is positional, and the store goes in `memory_store_id`. No `view` argument is needed, because `retrieve` defaults to `view="full"` and includes the content. The `view` option matters mainly on list endpoints, where `memories.list` defaults to metadata only.